For a property listings site, Anika writes a TypeScript agent that should check whether hosted apartment photos match their captions. Her tool currently returns each photo's address as text.

With the Claude Agent SDK, a custom tool can return the picture itself in an image block, which holds base64 bytes inline and has no URL field. The `tool()` handler fetches the address, loads the response into a `Buffer`, takes the required `mimeType` from the `content-type` header (defaulting to `image/png`), and encodes the bytes with `toString("base64")`.

```typescript
import { tool } from "@anthropic-ai/claude-agent-sdk";
import { z } from "zod";

tool(
  "fetch_image",
  "Fetch an image from a URL and return it to Claude",
  { url: z.string().url() },
  async (args) => {
    const response = await fetch(args.url);
    const buffer = Buffer.from(await response.arrayBuffer());
    const mimeType = response.headers.get("content-type") ?? "image/png";

    return {
      content: [{ type: "image", data: buffer.toString("base64"), mimeType }]
    };
  }
);
```

Claude sees PNG, JPEG, GIF, and WebP photos as visual input. Any other type is saved to disk, and Claude gets only its path as text.